Ingrid runs developer tooling for an open-source database project. Her team has its own GitHub App, and she wants its bot to request a fresh approval evaluation so maintainers don't have to. She hopes this also unblocks pull requests from forks.

Claude Approvals, the check that reports who still has to approve a pull request, can act on this comment from a GitHub App's bot account:

```
@claude approvals rerun
```

The comment starts an evaluation in which classifiers can run, and those runs are billed, so each bot comment can cost money.

It won't unblock forks, because a bot's comment doesn't vouch for a fork's commit. Until a maintainer vouches, no classifier's answer counts there. Outside observe mode, a person with write access vouches by reading the change and commenting `@claude approvals rerun` followed by the latest commit's full SHA, as the comment's only text.